**Which file defines what the breakdown diagnosis skill hands to the daily report in claude-for-manufacturing?**

That handoff is defined by `downtime-record.md`, the downtime record contract, in the `shared/contracts` folder of the claude-for-manufacturing plugin in the GitHub repository anthropics/claude-plugins-official. A contract in this plugin defines the shape that one skill emits and another consumes. For the downtime record, the emitting skill is `breakdown-diagnosis` and the consuming skill is `daily-production-report`, which takes the record into its downtime log and its exceptions. The file is at contract version 3, and it belongs to Chain 4, the chain named "breakdown to next report". Rules that govern every contract in the plugin live in the README.md in the same folder.